Delight.ai adopted Claude Code in November, and software engineer Clara Park said its weekly pull request (PR) creation and merge counts have roughly doubled since then. In early November the company had around 700 PRs created and 600 merged per week. By May the figures were closer to 1.6K created and 1.3K merged per week. Park noted that the increase aligns with the growth in the company's Claude Code token usage.